Planning a trip around SF Tech Week in 2026, the founder of a music-licensing startup wanted somewhere to work between meetings and a chance to meet Anthropic staff in person. She went looking for dates and for what would be on offer.

The Claude Startups page listed Claude Founder House San Francisco for October 6–8, 2026, during SF Tech Week. Anthropic described it as "built for the next generation of great AI companies." The invitation named three activities: coworking with the Anthropic team, a number of talks and workshops, and a Founder Salon to close out the week. The coworking matched her need for a place to work near the team. Founder House is one of the event types that Anthropic hosts itself for startups.